**We reach Claude through a provider that doesn't support server-side refusal fallbacks. Does the Java SDK have anything for us?**

It does: `BetaRefusalFallbackInterceptor`. This is the Claude Java SDK's client-side option for refusal fallbacks, intended for providers that lack server-side support.

Fallbacks are opt-in, and a refused request that has none simply stops. Where server-side support exists, new Claude Fable 5.2 (`claude-fable-5-2`) code should by default send the `fallbacks` parameter on the beta messages call with the `server-side-fallback-2026-07-01` beta header. Your provider can't take that route, so the interceptor in your client is the piece to use. The Java SDK repository has an example at `anthropic-java-example/src/main/java/com/anthropic/example/FallbacksExample.java`.